A backend engineer at a logistics firm has found a helper routine, written by someone else, that she thinks would improve the Anthropic SDK for Rust. She did not write it and cannot present it as hers, because the project's Individual Contributor License Agreement v2.2 has contributors represent that each Contribution is their original creation.

Section 7 (Third-Party Work) of that agreement gives her a route. She may submit the routine to Anthropic, PBC separately from any Contribution of her own. With it she identifies the complete details of its source and of any license or other restriction that she is personally aware of, including but not limited to related patents, trademarks and license agreements. She also marks the work conspicuously with this wording:

```
Submitted on behalf of a third-party: [named here]
```

The third party's name takes the place of the bracketed text.